`proof.md` is the self-contained document produced after the rounds of a math-proof siege run end. The judge writes it, a worker checks it, and the judge finalizes it. Its Status section says plainly what is and is not proved. Extra steps can come first: unless the goal the run ends on was both proved and checked twice during the rounds, there are additional revision passes and a last wave of full proof attempts before finalizing.